To show details for one employee's Claude Code conversation, a railway operator's internal portal pages through the whole conversation list until it meets the ID it already has. The lookup takes dozens of requests.

The Compliance API, available to Claude Enterprise organizations, has a direct call for local sessions (conversations run on users' machines). It needs a Compliance Access Key with the `read:compliance_user_data` scope:

```bash
curl --fail-with-body -sS \
  "https://api.anthropic.com/v1/compliance/apps/sessions/local/clls_01HxKpLmNoPqRsTuVwXyZaBc" \
  -H "x-api-key: $ANTHROPIC_COMPLIANCE_ACCESS_KEY" \
  -H "anthropic-version: 2026-10-21"
```

`GET /v1/compliance/apps/sessions/local/{session_id}` returns the same session object the list endpoint returns. There is no envelope, so the portal parses the object directly instead of looking inside a `data` array. The response holds metadata only and no transcript content. A malformed session ID produces 400 Bad Request.